`directory_sync_enabled` and `allowed_invite_domains` illustrate two quiet outcomes on a first run of the Compliance API's daily Security posture check. For `directory_sync_enabled`, the store holds an `attested` activity with `accepted_risk`, created at `2026-10-20T15:04:00.220114Z`, and the endpoint returns `failed_check_accepted_risk`, `in_force`, and the same time in `attested_at`. That is row 1 of the decision table, a Match. For `allowed_invite_domains`, nothing is stored and the response is `descriptive` with `attestation` `null`, so set-aside rule S4 removes it before any comparison.